**Our Claude app outputs Word documents. Will they preview in the claude-api skill's eval report, and do they get packed into `report.html`?**

There's no preview for them. In the full viewer, anything other than `image`, `svg`, `html`, `pdf`, `json` or `text` uses the kind `file`, which covers docx, pptx and similar formats, and appears as a download chip. Whether an attachment is packed into the report depends on size: paths under roughly 2 MB are inlined into `report.html`, and larger ones stay as download links. This describes the full viewer only. With the lite report, no attachment is rendered; it links the trace file and you open the referenced document directly.